No status lines appear when a Claude Messages API request asks for them without streaming, because the API then handles the display value as `"omitted"`. Leaving out the beta header fails more loudly, with a 400 error. A working call streams, names the `thinking-display-titles-2026-12-01` beta, and sets `display` inside `thinking` as shown here in the Python SDK's argument form:

```python
betas=["thinking-display-titles-2026-12-01"],
thinking={"type": "adaptive", "display": "titles"},
```

Passed to `client.beta.messages.stream`, these arguments produce thinking titles, the beta feature that says in a short line what Claude is working on as it reasons.